`resource_details.parent` is defined on `anthropic_access` events but holds no value yet. These events are Access Transparency's records, on the Compliance API Activity Feed, of Anthropic personnel viewing covered content. The field is typed as string or null and is intended for the identifier of the accessed content's parent, for example the ID of the conversation that contains a message. Until resources with parents are supported, it is either `null` or left out of the event.